**The session object returned after archiving on Amazon Bedrock**

When a client archives a session through the beta Archive Session endpoint of Claude Managed Agents on Amazon Bedrock, the reply is a `BetaManagedAgentsBedrockSession` object. This object represents a Managed Agents `session` on Amazon Bedrock and carries `"type": "session"`.

The example 200 response has nineteen top-level fields, which can be read in groups. Four label the session: `id`, `type`, `title` and `metadata`. State and timestamps appear in `status`, `created_at`, `updated_at` and `archived_at`. The setting of the work is in `agent`, `environment_id`, `working_directory`, `resources` and `resource_arn`. Two fields concern identity, `created_by` and `execution_identity`. The rest are `budget`, `stats`, `usage` and `outcome_evaluations`.

The `agent` field holds more than a reference. It embeds the agent's configuration: `id`, `name`, `description`, `system`, `model`, `mcp_servers`, `multiagent`, `skills`, `tools`, `type` and `version`. Its `model` is a nested object with an `id` such as `us.anthropic.claude-sonnet-5-5`, plus `effort`, `inference_geo` and `speed`.

Measurements are divided between two fields. The smaller one, `stats`, has only `active_seconds` and `duration_seconds`. The larger one, `usage`, also has `active_seconds` and adds the token counts `input_tokens`, `output_tokens` and `cache_read_input_tokens`. Three objects are nested inside `usage`. The `cache_creation` object splits into `ephemeral_1h_input_tokens` and `ephemeral_5m_input_tokens`. The `list_cost` object pairs a string `amount` with a `currency`. The `server_tool_use` object counts `web_fetch_requests` and `web_search_requests`.